`noncurrent_days = 3` is fixed for `slab/`, `media/` and `inventory/`, and for the same folders under `safeguards-data/`, in the lifecycle rules of a customer-held Enterprise Frontier Safeguards (EFS) S3 bucket. It removes a version 3 days after the version becomes noncurrent. The other fixed settings are `days = 14` for current inventory reports and `days_after_initiation = 7` for aborting incomplete multipart uploads across the bucket. One more rule has an empty filter and no day count:

```hcl
rule {
  id     = "anthropic-expire-delete-markers"
  status = "Enabled"
  filter {}
  expiration {
    expired_object_delete_marker = true
  }
}
```